# Should a listener call Claude or match strings?

Listeners in the Claude Agent SDK email agent demo are TypeScript scripts that react to events such as `email_received`. Two example listeners show the two approaches.

## String matching alone

The Package Tracking Watcher (`agent/custom_scripts/listeners/package-tracking.ts`, `id: "package_tracking"`) alerts the user when a package tracking email arrives. It relies on `includes` checks and regular expressions and never calls `context.callAgent`, the demo's method for querying Claude.

Its test has two parts, and both must pass. The lowercased sender has to contain `amazon.com`, `fedex.com`, `ups.com` or `usps.com`. The lowercased subject has to contain "shipped", "delivered", "out for delivery" or "tracking".

```typescript
if (!isPackageEmail || !hasTrackingKeywords) return;
```

Follow this pattern when a short list of senders and subject words identifies the email and supplies what the alert needs.

## A keyword filter followed by a model call

The Meeting Request Extractor needs dates, times and locations from free-form body text, so it asks Claude. It still filters first:

```typescript
const subject = email.subject.toLowerCase();
const hasMeetingKeywords =
  subject.includes("meeting") ||
  subject.includes("schedule") ||
  subject.includes("call") ||
  subject.includes("sync");

if (!hasMeetingKeywords) return;
```

Only emails that survive this check go on to `await context.callAgent<MeetingDetails>({ prompt, schema, model })`. `MeetingDetails` is a TypeScript interface with the same shape as the JSON Schema in `schema`, so the handler receives a typed object. The example sets `model: "sonnet"` and states better understanding for extraction as its reason.

Choose this pattern when the answer depends on reading the message. The limit is that the filter looks at the subject only, so a meeting proposal titled "Thursday?" never reaches the model.